**Q: After resuming in Claude Code I see "Couldn't reconnect to your Remote Control session". Do I have to quit and throw away what's open in my terminal?**

No. Your local session keeps running without Remote Control in the meantime, and what's missing is the connection from claude.ai/code or the Claude mobile app. The message follows `claude --resume` or `claude --continue` when the reconnection fails for a possibly temporary reason, and you have two ways forward.

To retry the connection, run this at the Claude Code prompt:

```text
/remote-control
```

To create a new Remote Control session instead, start a new session from your shell:

```bash
claude --remote-control
```